**We're on Claude Opus 5.6, and the migration steps I have are for going from Opus 5.5 to Fable 5.2. Do they apply to us?**

Most of them do. Claude Opus 5.6 shares its prices, rate limits, and default effort with Claude Opus 5.5, so follow the Claude Opus 5.5 steps and treat `claude-opus-5-6` as the ID you replace with `claude-fable-5-2`. Plan first for what differs: thinking blocks on model switches, fallback models, and structured output limits.

One step may be skippable. The prefix check fails a Messages API request that sends thinking blocks back after `system`, `tools`, or earlier messages were edited. If your code already passes it on Claude Opus 5.6, no retest is needed, because Claude Fable 5.2 looks for the same edits to earlier turns.